**Q: My prompts are already as small as I can make them, and nobody is waiting on these jobs in real time. Is there any other way to pay less on the Claude Platform?**

Use the Batch API. It leaves the tokens you send and generate as they are and changes the delivery contract instead. You submit a set of requests to be processed asynchronously within 24 hours, and every token in them bills at 50% off.

In Anthropic's Python SDK, with `MODEL` as your model string and `claims` as your records:

```python
batch = client.messages.batches.create(
    requests=[
        {
            "custom_id": c["id"],
            "params": {
                "model": MODEL,
                "max_tokens": 1024,
                "messages": [{"role": "user", "content": c["summary"]}],
            },
        }
        for c in claims
    ]
)
```

Batch requests are single-shot, with no mid-batch tool loop, and they suit non-interactive workloads.